**The `big-query` example in skill-creator**

`big-query` is an example skill in the skill-creator guide that ships with the financial-analysis plugin of Anthropic's financial-services repository. It shows when to bundle a reference, meaning documentation that Claude loads into context as needed. The skill would answer queries like "How many users have logged in today?" Querying BigQuery requires re-discovering the table schemas and relationships each time, and so a `references/schema.md` file documenting the table schemas would be helpful to store in the skill.